**A history with three models' reasoning in it**

Imagine a conversation holding thinking blocks from Claude Haiku 5.5, Claude Sonnet 5.5, and Claude Opus 5.6, about to move to Claude Opus 5.5. No single answer covers it. Opus 5.5 reads the Haiku 5.5 and Sonnet 5.5 blocks but can't read the Opus 5.6 ones, so each source model is compared with the destination on its own. This is how preserved thinking handles model switches, and it works identically on every platform.